If a Claude API application is slow to start replying, look at what it sends. Cut the number of input tokens per call. Where the same static prefix opens every request, cache it with prompt caching so it isn't reprocessed, and if traffic comes in bursts, pre-warm that cache. When conversations run long or contain many images, you can avoid resending them on each call by using message threads.